A borrower who wants to know how much is still available to withdraw on a Flexi loan, or what remains outstanding on an active loan, can get the answer through Claude. Loan status and the size of each equated monthly instalment (EMI) can be looked up in the same way, along with other Flexi loan details. The information comes from the borrower's Bajaj Finance account, which Claude reaches through the Bajaj Finance connector offered in the Claude marketplace.